Nothing in the existing tool groups suits what Fatima has built. She handles operations for an events company, and her Slack alert tool feels out of place beside the document-search tools in Anthropic's agent-sdk-workshop.

The shared library, `02-breakouts/_shared/tool_library.py`, allows a new category. In Python, Fatima creates a new server with the Agent SDK's `create_sdk_mcp_server()` containing her `@tool` function. She then adds a new key to `TOOL_CATALOG`, mapped to that server and its tool names:

```python
notifications_server = create_sdk_mcp_server(
    name="notifications", version="1.0.0",
    tools=[send_slack_message],
)

TOOL_CATALOG = {
    # existing categories stay above
    "notifications": (
        notifications_server,
        ["mcp__notifications__send_slack_message"],
    ),
}
```

The key she chooses, `"notifications"`, is the category name. It forms the middle part of each full tool name, and it is the value she lists in `TOOL_CATEGORIES` in a breakout's `config.py` when she wants to use the tool.